**Code search and keyword search compared: `find_standard_statement`**

The `k12-lesson-plan-creation` skill in anthropics/k12-teacher-skills looks up academic standards in the Learning Commons Knowledge Graph with a single tool, `find_standard_statement`, which can be called in two ways.

```
find_standard_statement(code=<code>, academicSubject="<subject>")
find_standard_statement(keywords=["<word or phrase>", "<word or phrase>", …], academicSubject="<subject>")
```

| | Code search | Keyword search |
|---|---|---|
| When the skill starts with it | A code is named by the teacher or in the source lesson | No code is provided |
| Input | One standard code | A list of topic words or phrases |
| Matching rule | Prefix match on the code and everything beneath it | A standard matches if any keyword appears in its description |

Prefix matching makes the breadth of a code search depend on the code. The leaf `3.NF.A.1` brings back only that standard, and the parent `2.OA` brings back `2.OA` together with all `2.OA.*`.

The two searches feed each other. An empty code search probably means that the code's format differs from the graph's, so the skill falls back to keywords. Those results carry real `code` values, which show the correct format for a retried code search. Starting from keywords, the skill picks the best match in the returned `standards` array, and that match's `code` can seed a follow-up code search, for example on its parent prefix to pull the whole family of standards.

When a returned standard has children, they arrive in its `subStandards` array. The skill uses whichever is most relevant to the user's request, the standard itself or one of its sub-standards.